What a platform states about a customer, such as account status, country, entity type, onboarding time, hashes of email and name, and the platform's own reference, goes into one nested object when a user profile is created with the Claude API's beta `POST /v1/user_profiles`. That object is `external_user_details`, and any of its fields (`account_status`, `country`, `entity_type`, `onboarded_at`, `email_hash`, `name_hash`, `reference_id`) may be omitted. Integrations on the legacy `user-profiles-2026-03-24` or `user-profiles-2026-08-18` beta header cannot send it. They use the top-level `external_id`, joined by `external_user_onboarded_at` under `user-profiles-2026-08-18`.